**Q: We run Claude Managed Agents through Claude Platform on AWS. How do session charges show up? A sister team is on Google Cloud and asked something similar.**

On Claude Platform on AWS, the charges are expressed in Claude Consumption Units, the billing unit used there. Claude Managed Agents bills for two things, tokens and session runtime, and both kinds of session charge convert to Claude Consumption Units at the standard rate. For your sister team, the offering named Claude Models on Google Cloud (Anthropic managed) bills usage in Claude Consumption Units as well. Don't confuse Claude Platform on AWS with Amazon Bedrock: on Bedrock, AWS bills Claude Managed Agents usage and Anthropic's listed Managed Agents rates don't apply.